Two environment variables and one `gcloud` command provide the account-specific values for retrieving Managed Agents sessions from `claude.googleapis.com`. `ANTHROPIC_GOOGLE_CLOUD_PROJECT` and `ANTHROPIC_GOOGLE_CLOUD_WORKSPACE_ID` complete the URL path, and `gcloud` prints the access token for the `Authorization` header.

```bash
curl https://claude.googleapis.com/v1/projects/$ANTHROPIC_GOOGLE_CLOUD_PROJECT/locations/global/workspaces/$ANTHROPIC_GOOGLE_CLOUD_WORKSPACE_ID/invoke/v1/sessions \
    -H 'anthropic-version: 2026-10-21' \
    -H 'anthropic-beta: managed-agents-2026-04-01' \
    -H "Authorization: Bearer $(gcloud auth application-default print-access-token)"
```

The result is the full request for the Claude API's beta List Sessions endpoint on Google Cloud (Anthropic managed).